The knowledge manager at an engineering consultancy runs an AI agent that answers staff questions from a searchable document store fed by uploads and automatic imports. One day it gives a confidently wrong answer, and she asks whether someone could have planted it. Anthropic's guide "Zero Trust for AI Agents" describes this as RAG poisoning, where RAG (retrieval-augmented generation) means answering from retrieved material. The attack introduces malicious data into vector databases, the stores that such agents search, by three routes: poisoned sources, direct uploads or over-trusted pipelines. The agent retrieves the contaminated context when answering queries. The result, according to the guide, is that it produces false answers or executes targeted payloads.